**Q: Cheat sheet wanted: which verb and path for list, upload, fetch, promote and remove a plugin on Claude Enterprise?**

The Plugins API handles all five with two paths.

| Task | Request |
| --- | --- |
| List the organization's plugins | `GET /v1/organizations/plugins` |
| Upload a new plugin | `POST /v1/organizations/plugins` |
| Look up one plugin | `GET /v1/organizations/plugins/{plugin_id}` |
| Choose the version members are served | `POST /v1/organizations/plugins/{plugin_id}` |
| Delete a plugin | `DELETE /v1/organizations/plugins/{plugin_id}` |

Promoting and rolling back are the same operation: each picks which version members get, so each uses the `POST` on the plugin's own path. Requests need an Enterprise Admin API key. The reads accept the `read:plugins` scope, and the other three accept `write:plugins`.